A platform engineer at a media company routes all Claude Code traffic through an in-house proxy by setting `ANTHROPIC_BASE_URL`. Developers ask whether long sessions will still get the cheaper re-reads they had when connecting directly, and where that saved work is now kept.

They are asking about prompt caching, in which the serving infrastructure reuses content it has already processed. With a custom `ANTHROPIC_BASE_URL` or an LLM gateway, the cache lives wherever the requests are forwarded. It is server-side, not on the developers' machines.

Whether caching works at all depends on the gateway, so she cannot promise it without checking. Claude Code sends `cache_control` markers in its requests. A gateway that forwards them unchanged caches the same as the provider's own endpoint. One that removes them while returning success causes the entire conversation history to bill as uncached input on every turn.